**Which PHP classes to import for schema-constrained Claude replies**

To make Claude's response follow a plain JSON schema from PHP (the structured outputs feature), a script has to describe the output format and then place it in an output configuration. It sends both with a call whose arguments are named and written in camelCase, like `maxTokens: 1024`, and it may identify the model by a string such as `'claude-opus-5-6'`.

```php
use Anthropic\Messages\JSONOutputFormat;
use Anthropic\Messages\OutputConfig;

$format = JSONOutputFormat::with(schema: $schema);

$message = $client->messages->create(
    maxTokens: 1024,
    messages: [['role' => 'user', 'content' => $prompt]],
    model: 'claude-opus-5-6',
    outputConfig: OutputConfig::with(format: $format),
);
```

The format class is `Anthropic\Messages\JSONOutputFormat`, with `JSON` in capitals, and the configuration class is `Anthropic\Messages\OutputConfig`.